"What should an AI agent be able to do on this page that it can't do yet?" A librarian responsible for a public catalogue page asks this after looking over its search form and its rows of links. He would like suggestions that point to something real on the page.

WebMCP Evaluator, a Claude marketplace plugin that reviews one public HTTPS page, answers in the "Recommended tools" part of its build plan. That part lists tools to add, and every recommendation is tied to a link, a form, or a WebMCP tool that the page already registers. Because each entry has that anchor, the librarian can find the element behind a suggestion on the catalogue page and show it to whoever builds the tool.